**When should I write my own tool loop for the Claude Messages API? I need to catch tool errors and tweak results, so I assume the SDK tool runner is out.**

Those two needs fit the tool runner (beta), the SDK helper that executes tools and returns results automatically. It supports error interception: you inspect a result before it returns to Claude, with `generate_tool_call_response()` or `generateToolResponse()`, then stop early or handle it. It also supports result modification, such as adding `cache_control` for prompt caching or transforming the output.

A manual agentic loop, in which your code sends each request and runs the tools, is recommended for three other cases: human-in-the-loop approval, custom logging, and conditional execution.